**generate-changelog in claude-agent-sdk-python: new entry goes at the top, built from commits and PRs?**

Correct on both counts. The `generate-changelog` command, a prompt file at `.claude/commands/generate-changelog.md` in the anthropics/claude-agent-sdk-python repository, instructs Claude to add a section for the new version at the top of CHANGELOG.md, placed right after the '# Changelog' heading. The newest release therefore sits directly beneath that heading.

For the content of the entry, the command tells Claude to review the recent commits and the merged pull requests since the last release, and to use them to generate meaningful changelog content for the new version.